Claude Code saw input that misses the cache decrease by more than 50%, Anthropic reported. A cache miss is input that cannot be read from cache. Longer sessions with more context would be expected to produce a higher rate of misses, but Anthropic found the opposite. It said the improvement was less specific to Claude Opus 5.5 and more the result of many Claude Code features added over the preceding six months.